# A note to a new teammate about `await` and raw responses

Priya,

Your ticket is to finish our move to the `anthropic` Python SDK 1.x in the files that use `.with_raw_response`, the accessor that gives us a response object so that we can read headers as well as the body. Here is how I would approach it.

For each file, establish first whether the response is sync or async. Look at the client that the accessor hangs off: `AsyncAnthropic` and the other `Async*` platform clients are async. If the client is built far away, look at the call, because an `await` in front of `.with_raw_response...(...)` tells you the same thing. Seeing `async def` above the code is not enough evidence by itself.

Most of our async cases follow this 0.x pattern:

```python
raw = await client.messages.with_raw_response.create(...)
print(raw.headers["request-id"], raw.text)
message = raw.parse()
```

The top line survives as written. The two below it end up like this:

```python
print(raw.headers["request-id"], await raw.text())
message = await raw.parse()
```

You will find that `raw` often travels. A helper returns it, a second variable holds it, or a fixture supplies it to a test. Follow it to every place where the body is read, and edit those places only when you can show that the value started at a `.with_raw_response.` call. Our other objects with `.parse()` methods or `.text` attributes are outside this change.

Watch for double awaits as well: a read such as `await raw.text()` needs exactly one.

Tomas